**Claude Max, Ultra, and Team plan API credits in Linked billing**

Claude Max, Ultra, and Team plans come with monthly API credits, and those credits are among the promotional ones that can't pay for a request billed by an app through Linked billing. Linked billing is the Claude Platform OAuth feature, in beta, that charges an app's Claude API usage to a linked organization. Credits granted under Anthropic's partner, VC, and startup programs are also ineligible for such requests, whereas credit bought in the Claude Console can pay.